**Q: Our team already uses Google Cloud. Does domain login for the MCP Registry force me to use a local `key.pem`, or can Google KMS hold the signing key?**

Google KMS can hold it. DNS authentication to the official MCP Registry (in preview) works with an Ed25519 signing key created there. Log in with the gcloud CLI, set the project, create a keyring in the `global` location, and create the key:

```bash
MY_PROJECT="myproject"
MY_KEYRING="mykeyring"
MY_KEY_NAME="mykey"

gcloud auth login
gcloud config set project "${MY_PROJECT}"
gcloud kms keyrings create "${MY_KEYRING}" --location global
gcloud kms keys create "${MY_KEY_NAME}" --default-algorithm=ec-sign-ed25519 --purpose=asymmetric-signing --keyring="${MY_KEYRING}" --location=global
gcloud auth application-default login
```

The last command is separate from the first login. It enables Application Default Credentials (ADC) so that the `mcp-publisher` tool can sign.